**Q: My worry with AI shopping assistants is made-up prices and pushy upselling. A colleague told me Anthropic's commerce blueprint has guardrails aimed at both. Is she right?**

A: She is. Anthropic says the shopping agent in its blueprint for commerce agents on Claude features guardrails designed to constrain prices and products to actual catalog data, so that what the agent offers is tied to what the store really lists. It also says the agent avoids manipulative upsell patterns. The wording "designed to" describes what the catalog guardrails are intended to do.